**Q: My vector search already returns results sorted by similarity. Surely a second model sorting them again is redundant?**

It isn't, because the two kinds of method are built for different jobs. According to the Claude Cookbook guide "Enhancing RAG with contextual retrieval" (September 13, 2024), initial retrieval methods such as embeddings and BM25 keyword search are optimized for speed across millions of documents. A reranking model, which rescores the candidates that the first search returned, is slower but more accurate. Since it sees only a smaller candidate set, such as 100 chunks, it can afford deeper analysis of each one. The guide calls this a speed/accuracy trade-off that works well in practice for RAG (Retrieval Augmented Generation): fast search narrows the corpus, and the reranker picks the most relevant chunks.